The maintainer of a small open-source Java library is tidying up before a release. Import statements have grown messy after many contributions, several files have small errors, and some code needs restructuring. He would like Claude Code to have proper tooling behind this cleanup.

The Java LSP (Eclipse JDT.LS) plugin, found on the Claude marketplace, covers that kind of work. Its refactoring capabilities include import organization, code actions, quick fixes, and source refactoring. Import organization applies to the messy imports, quick fixes to the small errors, and source refactoring to the restructuring. The plugin integrates the Eclipse JDT Language Server with Claude Code, and Claude Code uses that server for refactoring operations on Java projects. The maintainer needs Java 17+ (JDK) and the `jdtls` binary, and once the plugin is installed the server activates automatically for `.java` files.